**Q: Just connected Benchling to Claude. Any good prompts for checking our results against the literature?**

Two example uses of the Benchling integration in Claude fit that goal. Cross-source comparison sets specific internal results beside published work:

"Compare the IC50 results from my last two Benchling experiments with recent PubMed articles on AAV stability."

Insight summarization takes a broader view, pulling out the main findings and relating them to what is appearing externally:

"Summarize the key findings from Benchling experiments and highlight how they align with external literature trends."

Both prompts combine your Benchling data with public literature, which the integration lets you choose to include.